Two pieces of data are stored for a security control that someone has attested to in claude.ai. One piece is structured, covering things like the value chosen and the time. The other is written text that the person supplied as an answer. Anthropic calls these the fields and the comment, and together they make up the control's latest Security posture attestation, which captures the organization's standing on that control.